**On-call handover: what you may remove and what you may not**

You are taking over two deployments of self-hosted Claude Managed Agents, one on Docker Compose and one on Kubernetes. In both, every session keeps its files in its own volume. Storage alerts are handled differently on each.

**Docker Compose host.** Treat a low-disk alert as a database alert. Session volumes have no size limit and share the disk that the database uses, so when they fill it the database stops. Watch the disk and free space when it runs low. To find out which volumes are large, use the command that lists each volume's size:

```
docker system df -v
```

Do not run the following command on the Docker host under any circumstances:

```
docker volume prune --all
```

A live session that is between turns loses its files to that command.

**Kubernetes cluster.** A session's volume remains until one of two things happens: the session ends, or it passes an idle limit that we set as operators. If volumes pile up, look at which sessions are still open and at that limit.

**Before you delete any session.** Deleting discards whatever changes to memory stores the session's sandbox has not saved yet. Archive the session first so that the sandbox has time to save them, and delete it after that. The 1-hour limit on a sandbox also loses unsaved memory store changes, so a report of missing changes during a long turn does not have to mean that someone deleted a session.